**Q: If the earnings preview says something like "management guided comp sales +3-4%," how would I trace that back to who actually said it?**

Look in the Transcript Claims group of the appendix. The report template for the earnings-preview-beta skill in the S&P Global plugin (anthropics/financial-services repository) has each transcript entry give the quoted excerpt, name the quarter's earnings call transcript along with its `key_dev_id`, and identify the speaker by name and title. The source line follows this pattern:

```html
<span class="src-label">Source:</span> <span class="transcript-ref">[Q# FY#### Earnings Call Transcript]</span> (key_dev_id: [ID]) — [Speaker Name], [Title]
```

The Value column for the template's sample transcript row reads N/A.